Attributing a drop in Claude API spend to its cause requires that changes arrive separately. If a developer both downscales images and specifies a tighter output shape, each edit is delivered as its own diff. After approved runs, each one shows how measured cost per task compared with the expectation, and states whether the pass rate was maintained. The `/claude-api cost-optimize` workflow calls this one diff per lever.